Midway through onboarding a bakery chain, the maker of a shift-rota assistant renamed the product, and the chain's manager could no longer connect. The developer needs to get this one person in now and wants to know when everybody else can join.

The assistant runs on Linked billing (Claude Platform OAuth, beta), through which customers link organizations and pay for the app's Claude usage. Sending a live app's change to review sets **Who can link** back to **Test users only**. The Claude Console shows the **Test users** list again, holding the people who were on it before, and it stays editable, so the developer can add the manager, who must set a monthly cap of $50 USD or less. After approval, any eligible customer can link, the list is hidden, and the testing cap rules stop. With invoiced billing, changes skip review entirely.